Granting the request-signing role and the session's role identical permissions misses a distinction in the Claude Managed Agents beta on Amazon Bedrock: the role a session runs as needs different permissions from the role that signs requests. The permissions for both appear in AWS's guide to Claude Managed Agents. When writing the policies, keep in mind that Claude Managed Agents has its own `bedrock:` IAM actions.